An exam-prep company generates giant question banks, and over time its jobs have spread across several Claude models, some old and some new. A few jobs need answers well beyond the synchronous limit, and the pipeline's owner wants to know which of them can be given more room.

The `output-300k-2026-03-24` beta header raises the output limit to 300k tokens on the Message Batches API. These models support it:

- Claude Opus 5.5, Opus 5, Opus 4.8, Opus 4.7 and Opus 4.6
- Claude Sonnet 5.5, Sonnet 5 and Sonnet 4.6
- Claude Haiku 5.5

A job on any of those nine models can be submitted as a batch with the header attached. The allowance is in beta and belongs to batch processing. On Claude Opus 5.5 and Claude Haiku 5.5, synchronous Messages API calls remain capped at 128K output tokens.